**I want to inspect the pagination wrapper of a Claude API list response, not the individual items. Can `ant` show it?**

Use `--format raw`. It prints the raw JSON bytes of the response body and doesn't auto-paginate, although list endpoints in the `ant` CLI normally do.

```bash
ant models list --format raw
```

The option also changes what `--transform` (the GJSON filter flag) runs against. Ordinarily it's applied to each list item, but with `--format raw` it's applied to the pagination envelope. An expression that matches nothing there makes the command fail with exit code 1.

The similarly named `--raw-output` is a different flag: it strips the JSON quotes from string results, like `jq -r`.